**`thinking` and `output_config.effort` in the Claude API**

`thinking` and effort are separate controls on a Messages request. The `thinking` field decides whether Claude reasons in thinking blocks. Effort, set at `output_config.effort`, decides how much work the whole response receives. A lower effort reduces cost or latency because everything scales down, thinking included. A higher effort is the first step toward more frequent or deeper thinking, and steering thinking from the prompt is the second. These request fields set both controls for Claude Opus 5.5:

```json
{
  "model": "claude-opus-5-5",
  "thinking": {"type": "adaptive"},
  "output_config": {"effort": "low"}
}
```